The tri-state rules of `agent_with_overrides`, the per-session override form in Claude Managed Agents, decide what happens to each overridable field. An omitted field is inherited from the referenced agent version. A field set to `null`, or to `[]` if it is a list, is cleared for the session. A field given a value replaces the agent's value in full. Clearing works without restriction for `system` and `skills`, whereas `model`, `tools` and `mcp_servers` each carry an exception that returns a 400 error.